Guests at a hotel chain use a concierge chat, and every failed Claude API call shows them the same apology. The PHP developer wants one notice when the app has hit a rate limit and another when the service is overloaded, which requires telling the failures apart in code.

The Anthropic PHP SDK supports this through `\Anthropic\Core\Exceptions\APIStatusException`, which exposes a `->type` property for programmatic error classification. Its values include `"rate_limit_error"` and `"overloaded_error"`, among others, so a default branch handles the rest.

```php
try {
    $client->messages->create(...);
} catch (\Anthropic\Core\Exceptions\APIStatusException $e) {
    $notice = match ($e->type?->value) {
        'rate_limit_error' => 'Too many requests right now.',
        'overloaded_error' => 'The assistant is busy.',
        default => 'Something went wrong.',
    };
}
```